You do not have to begin on the Claude Console's Sessions page to reach the viewer for a Claude Managed Agents (beta) session, and you can also watch a session from the terminal itself. One command in the `ant` CLI serves both purposes, opening the Console's session viewer or following the session where you type. That command is `ant beta:sessions connect`.